Suppose an MCP server exposes tools that Claude should be able to use, and the calling application is written in Rust. The application can declare those server tools as its own tools on the Claude API, or it can rely on the MCP connector. Those are the two options because Anthropic's Rust SDK (`anthropic`, in beta) provides no MCP helpers, so guidance built around such helpers needs one of these replacements in Rust.